Working from a bare terminal with no SDK, a ski resort's IT technician wants one paste-ready command to create an agent that drafts staff rotas, with no shell and no web access.

Claude Managed Agents (beta) can be driven with plain cURL. A `HEADERS` array carries the content type, API key, API version and beta header, and the request goes to `/v1/agents`:

```bash
export ANTHROPIC_API_KEY="your-api-key"

HEADERS=(
  -H "Content-Type: application/json"
  -H "x-api-key: $ANTHROPIC_API_KEY"
  -H "anthropic-version: 2026-10-21"
  -H "anthropic-beta: managed-agents-2026-04-01"
)

curl -X POST https://api.anthropic.com/v1/agents \
  "${HEADERS[@]}" \
  -d '{
    "name": "Restricted Agent",
    "model": "claude-opus-5-6",
    "tools": [
      {
        "type": "agent_toolset_20260401",
        "default_config": { "enabled": true, "permission_policy": { "type": "auto" } },
        "configs": [
          { "name": "bash", "enabled": false },
          { "name": "web_fetch", "enabled": false },
          { "name": "web_search", "enabled": false }
        ]
      }
    ]
  }'
```

The `agent_toolset_20260401` entry is the built-in agent toolset. Its `default_config` enables the tools, and `configs` switches off `bash`, `web_fetch` and `web_search` one by one. The `auto` permission policy means a call can pause for approval; the technician should answer `deny` whenever the run is unwatched and never answer `allow` to every paused call.